# Who raised the error? Sorting vault credential failures by origin

Claude Managed Agents keeps the value of an `environment_variable` vault credential out of the sandbox. Code there holds an opaque placeholder, and the real secret is substituted at egress. The type is not supported with self-hosted sandboxes. When such a credential misbehaves, the party that reports the error narrows the cause.

## The Claude API returns 400 on create or update

Inspect `injection_location`, the object whose `header` and `body` flags choose where the secret is substituted. A request that would leave both flags disabled gets a 400, since a credential needs at least one enabled location. An explicit `null` gets a 400 as well, whether it stands for the whole object or for one field:

```json
{"injection_location": {"header": true, "body": null}}
```

Remove the `null` entry from the payload.

## The client quits before touching the network

The tool is validating the key's format locally. A test such as "starts with `sk-`" runs against the placeholder, and the client may fail at startup.

## The third-party service reports an authentication error

Two causes are worth checking first.

- **The key travels in the body and the credential came from the Console.** Console credentials are header-only by default, whereas an API create that omits `injection_location` enables both locations. A key sent in a form or JSON field passes through as the literal placeholder. Tick body injection in the Console form, or `POST` the credential with `{"injection_location": {"body": true}}`.
- **The client signs its requests.** Schemes that compute a signature from the secret, AWS SigV4 among them, run inside the sandbox. The signature is derived from the placeholder, and the service rejects the request.